The `agentmail` component shares its name with the AgentMail plugin in the Claude marketplace and is meant for building with the AgentMail SDK in TypeScript or Python. It covers workflows for inboxes, messages, threads, drafts, attachments, domains, allow/block lists, pods, webhooks and WebSockets. Programmatic agent sign-up is also within its scope.